After a year of experimenting, a doctoral student has lost track of what she has added to Claude. She wants a complete inventory before starting her next chapter.

Claude's Plugins page holds that list, and reaching it takes three steps:

1. Click "Plugins" in the sidebar, or go to claude.ai/plugins.
2. Open Your plugins > Show all.
3. Use the quick filters to show plugins that contain only skills or only connectors.

Her earlier connectors, skills, and plugins remain installed after the move to this page, so she has nothing to re-add. The steps work once her account has the unified page. It is live on Free, Pro, Max, and Ultra plans, rolls out gradually to Team plans from November 30, 2026, and comes to Enterprise plans in the weeks after.